**The `.my-app` container rule for an MCP App in Claude**

`.my-app` is an example CSS class that styles the container of an MCP App, an interactive interface within Claude's conversational flow. It sets four properties from the style variables that the host client supplies: the primary background color, the primary text color, and the medium text size with its matching line height.

```css
.my-app {
  background: var(--color-background-primary);
  color: var(--color-text-primary);
  font-size: var(--font-text-md-size);
  line-height: var(--font-text-md-line-height);
}
```